**Q: I pin an Opus model in Claude Code with `ANTHROPIC_DEFAULT_OPUS_MODEL`. When a safety flag makes the session switch models, it goes to my pinned model, right?**

Not on the Anthropic API as of Claude Code 2.1.284 (September 28, 2026). That release changed safety-related model switches in sessions that pin an Opus model, whether the pin comes from `ANTHROPIC_DEFAULT_OPUS_MODEL` or from `modelOverrides`. On the Anthropic API, the API began picking the model to switch to for each kind of flag, in place of the pinned model. So don't count on your pin to determine the target of a safety-related switch there. The change was reported for the Anthropic API and for safety-related switches in particular.